Lena, a freelance photographer, uploads a receipt to every bill she enters in Xero, so she would be puzzled if a month-end check showed none on file. One missing parameter would cause exactly that. Xero stores attachments on the bill or invoice, and the `has_attachments` field is returned only when `include_line_items=true` is passed to `get_bills` and `get_invoices`. Without that parameter the field is absent, and every document looks receipt-less.

The Xero reference in the month-end-prep skill of Anthropic's Small Business plugin lists both reads with `include_line_items=true` for the close. With it passed, Claude can read `has_attachments` and mark a true value as "receipt on file (Xero)."